A weather-content company finished moving a workspace to its own storage and in-house review, and a developer assumes that the nightly bulk job writing regional forecast blurbs is now allowed there. The organization has a Legacy Zero Data Retention (ZDR) arrangement with Anthropic.

The assumption is wrong. The workspace now uses Enterprise Frontier Safeguards (EFS), so Anthropic Human Review, the Anthropic team's review of automated safety findings, is always off in it. On Claude Platform, an organization with a Legacy ZDR arrangement can't use the Batch API with Anthropic Human Review off, and that exception includes workspaces that have moved to EFS.

Two routes remain. The job can send its forecast requests through the Messages API instead, or the developer can send the batches from a workspace that has Anthropic Human Review on.